Credentials for a Zoom Team Chat chatbot belong in environment variables, not in the code itself. A client ID, for instance, should be loaded this way:

```javascript
const CLIENT_ID = process.env.ZOOM_CLIENT_ID;
```

Developers borrowing from Zoom's official samples may come across outdated code, because some samples may use deprecated patterns. That caution is given in the Deprecation Notes of the Team Chat samples reference in the Zoom plugin for Claude, which names hardcoding, as in `const CLIENT_ID = 'abc123';`, as an old pattern to avoid.